Priya is a grant writer at a community health center. She returns to some of her Cowork tasks in Claude Desktop only once a quarter, and she treats the task list as her archive. IT has announced that the center's Claude Enterprise organization will soon have the HIPAA configuration applied.

She should back up her local work before that happens. After the HIPAA configuration is applied, members' computers can permanently delete Cowork (local mode) tasks, meaning tasks from local Cowork sessions, that have been inactive for 30 days. If the administrator sets a different cleanup period, that period is the one that counts. A task she last touched two months ago is past the 30-day mark.

Administrators are advised to ask all members for this backup as part of preparing computers, before the Primary Owner applies the configuration.